**Q: Do I have to launch some background service before using `mcpdo`? And will it keep running forever afterwards?**

No on both counts. `mcpdo`, the experimental MCP client in the `@modelcontextprotocol/inspector` package, keeps its open connections in a local background daemon named `mcpdod`. You never start `mcpdod` by hand, because `mcpdo` launches it on demand. It also stops the daemon once the last connection has closed.

With a single connection open, the life cycle looks like this:

```bash
mcpdo connect my-server      # mcpdod is started on demand
mcpdo disconnect my-server   # last connection closed, so mcpdod stops
```